**What's the right order of steps for reading a Zoom whiteboard over MCP? Should I list first?**

Listing comes before fetching. The `zoom-mcp/whiteboard` skill in the partner-built Zoom plugin (GitHub repository anthropics/knowledge-work-plugins) lays out a three-step read workflow for Zoom Whiteboard MCP:

1. Use a user OAuth token with the Whiteboard read scopes, which are `whiteboard:read:list_whiteboards` and `whiteboard:read:whiteboard`.
2. Call `list_whiteboards` to discover the accessible whiteboards and confirm the correct `whiteboard_id`, the identifier of the board you want.
3. Call `get_a_whiteboard` with that `whiteboard_id`.

The ID confirmed in the second step is the input to the third.